An accountant on Claude Pro will be offline for most of the holidays. He asks whether he can hand his doubled usage and his one-time clearing of limits to a coworker, or swap them for money off his bill.

The terms of the Holiday 2026 usage promotion rule out both ideas. The offer, including the limit reset, has no cash value and can't be transferred to anyone else. It may also be removed for fraud, abuse or a violation of Anthropic's terms. The scheduled end is January 3, 2027 at 4pm PT, but that date isn't guaranteed: Anthropic may end or change the offer early, and if it does, it will tell users in the app. The accountant can use what he has time for on his own account.